**Must I read a whole PDF into a byte array before uploading it?**

*My old HTTP code always loaded the bytes first and then posted them. I've got a PDF on the local filesystem and the Anthropic Java SDK. Same routine?*

Your code doesn't need to load the bytes first. Open the path as a stream with `Files.newInputStream` and give that stream to the `value(...)` method of a `MultipartField<InputStream>` builder. `MultipartField` is the SDK class that carries file content. Set the content type to `application/pdf` on the same builder.

```java
FileUploadParams params = FileUploadParams.builder()
    .file(
        MultipartField.<InputStream>builder()
            .value(Files.newInputStream(Paths.get("/path/to/file.pdf")))
            .contentType("application/pdf")
            .build()
    )
    .build();

FileMetadata fileMetadata = client.files().upload(params);
```

`Files` and `Paths` come from `java.nio.file`, and `client` is your `AnthropicClient`.